Samira, a consultant, finds a ready-made Terraform module online that would save her an afternoon. It has nothing to do with AI, so she figures that running it on her work laptop can't touch the Anthropic logins stored there.

The Anthropic Terraform provider's docs warn otherwise. Three kinds of things in a Terraform run can read Anthropic credentials on the machine: provisioners, `external` data sources, and other providers. They can read credentials in two places, the environment and the `~/.config/anthropic` directory. An exported `ANTHROPIC_API_KEY` or `ANTHROPIC_AUTH_TOKEN` is an example of the first.

A module that includes any of those three could therefore reach Samira's credentials, whatever its stated purpose. The instruction in the docs is: "Run only configurations and modules that you trust." Samira reads through the module's code before deciding whether to run it.